**Worked example: reading a Get Federation Rule response from the Claude API**

A federation rule binds an external OIDC identity to Anthropic. The Claude API returns one from `GET /v1/organizations/federation_rules/{federation_rule_id}`, which requires an `org:admin` OAuth access token and does not accept Admin API keys. Below is part of the example 200 response, in which many values are placeholders.

```json
{
  "id": "fdrl_01SDCCSbTxrXDpWc1phhtcfK",
  "name": "prod-deploy-pipeline",
  "match": {
    "audience": "audience",
    "claims": {
      "foo": "string"
    },
    "condition": "condition",
    "subject_prefix": "subject_prefix"
  },
  "target": {
    "service_account_id": "svac_01SDCCSbTxrXDpWc1phhtcfK",
    "type": "service_account",
    "service_account_name": "service_account_name"
  },
  "created_at": "2024-10-30T23:58:27.427722Z",
  "created_by_actor_id": "created_by_actor_id"
}
```

Start with `match`. It has four members in this example: `audience`, `claims`, `condition` and `subject_prefix`. Of these, `claims` is a map whose values are strings.

Next comes `target`. Its `type` is `"service_account"`, its `service_account_id` begins with `svac_`, and `service_account_name` sits beside the ID.

The last two lines are one of three timestamp and actor pairs. The full example also pairs `updated_at` with `updated_by_actor_id`, and `archived_at` with `archived_by_actor_id`.

Several top-level fields were trimmed from the excerpt. Alongside `id` and `name`, the complete response has `description` and `attributes`, the issuer fields `issuer_id` and `issuer_name`, and the token fields `oauth_scope` and `token_lifetime_seconds`. It also carries three workspace fields, which are `applies_to_all_workspaces`, `workspace_id` and `workspace_ids`.